**Q: I've run user research for years, and the slow part is always turning interview notes into something the team can act on. Does the Design plugin for Claude touch that stage?**

It does, according to its Claude Marketplace listing, which includes research synthesis among the things you can use Design for. The sample request shown for it reads:

"Synthesize findings from our last 5 user interviews into actionable insights"

In that example the input is a set of five recent user interviews, and the requested output is their findings pulled together as insights a team can act on. Research synthesis sits alongside critique, design system management, UX writing, accessibility audits and dev handoff in the plugin's description.